Getting the Vercel CLI (Vercel's command-line tool) initialized and a project linked takes one slash command for anyone using the Vercel plugin inside Claude Code:

```
/vercel-setup
```

Both steps, CLI initialization and project linking, are covered by it. More broadly, the plugin lists streamlined project setup with environment variable management among its key features.